A Bedrock profile ARN or a gateway alias contains no Claude id, so anthropics/commerce-agents treats a `model` value of that kind as an earlier model and runs the turn loop meant for models before the Claude 5.5 ones. The merchant agent's `analysis_model` is always judged by its own id. If the ARN or alias in `model` actually points to a later model, the deployment corrects the classification by putting the real id, for example `claude-sonnet-5-5`, in `underlying_model`.